Pointing External Storage at a different bucket through Terraform means replacement: the resource is destroyed and re-created, since the argument that describes the bucket has no in-place update. That argument holds two optional nested attributes, `aws` and `gcp`, and no other argument is required. In the Anthropic Terraform provider's `anthropic_beta_external_storage` resource it is called `provider_config`, shown here with sample values:

```terraform
provider_config = {
  aws = {
    account_id  = "111122223333"
    bucket_name = "acme-safety-retention"
    region      = "us-east-1"
  }
}
```